**Which blocks do I answer in the Python SDK?**

*`response.content` has a `server_tool_use` for `web_fetch` and a `tool_use` for my tool. Loop over both?*

Answer only the `tool_use` blocks, the client calls that your code executes. The Claude API runs `web_fetch` itself. Collect the results, check the stop reason, and call again with unchanged `tools`:

```python
tool_results = [
    {
        "type": "tool_result",
        "tool_use_id": block.id,
        # Replace with your tool's real output.
        "content": "Linux demo-host 6.8.0-52-generic x86_64 GNU/Linux",
    }
    for block in response.content
    if block.type == "tool_use"
]

if response.stop_reason == "tool_use" and tool_results:
    continuation = client.messages.create(
        model="claude-opus-5-6",
        max_tokens=4096,
        tools=tools,
        messages=[
            *messages,
            {"role": "assistant", "content": response.content},
            {"role": "user", "content": tool_results},
        ],
    )
```

A deferred fetch runs during this second request, and its `web_fetch_tool_result` is the first block of `continuation.content`. Put nothing besides the results in that user message.